# Design note: moving our MCP App from a custom connector to a directory listing

**Context.** Our MCP server currently reaches Claude as a custom connector, meaning customers add it by entering its URL. We are considering a directory connector, which is a server listed in Anthropic's directory after review. Our MCP App embeds a page from our own website and uses entry points.

**What we would gain.** Anthropic-held client credentials are offered to directory connectors only. While customers connect through the custom route, that option is closed to us.

**What depends on the Verified label.** Two features need more than a listing.

| Feature | Custom connector (today) | Directory connector (proposed) |
| - | - | - |
| Embedded websites | Where available, load once the person allows them in a conversation | Load only when the listing is Verified and allows their origins |
| Entry points | Where available, usable with no listing | Where available, usable only under a Verified listing |

**Risk.** A listing that is not Verified would leave directory users without the embedded page and without entry points, both of which custom connector users can have where the features are available. Verified status alone doesn't load the embedded page either, because the listing must also allow our site's origin.

**What stays the same.** Both connector types use the same MCP infrastructure, transport and authentication. On the custom route we still plan for the app's views to lose some device features.

**Decision.** Submit to the directory, make sure the listing allows the origin of the embedded page, and keep distributing the custom connector alongside it.